An attachment entry, in the claude-api skill's eval format, is a small JSON object that points to a file. Its `kind` names the type (`pdf` or `html`, for example), its `ref` is the file's path relative to the flow root (the eval's `.claude/hillclimb/<flow>/` directory), and it can carry an `alt` description.

```json
{"kind":"pdf","ref":"baseline/inputs/case_3.pdf","alt":"source doc"}
```

The entry above is an input attachment, which the full viewer, `build-report.mjs`, renders above the first user turn of the transcript.